Programmatic Tool Calling (PTC), in which Claude writes code that calls tools inside the Claude API's code execution environment, is most beneficial with large, metadata-rich datasets that need filtering, parsing or aggregation. Expense records that carry receipt URLs, approval chains and merchant details are one example of such data. PTC is also particularly valuable in scenarios where raw tool outputs would otherwise pollute the model's context, because the code can remove irrelevant material before it reaches the context window.